A continuous-improvement coordinator at a bottling plant is preparing a slide for supervisors. He wants the exact names of the ready-made routines that an AI add-on for factories offers, matched to the jobs they cover.

The Claude for Manufacturing plugin, listed on the claude.com marketplace, packages plant work as named skills. These six are among them:

- `breakdown-diagnosis` is for when a machine goes down.
- `breakdown-to-next-report` runs the chain from a machine going down to the diagnosis landing in tomorrow's production report.
- `custom-connector` reaches a manufacturing system that has no vendor MCP (Model Context Protocol) connection.
- `customer-inquiry-intake` reads a customer RFQ, a request for quotation, in whatever shape it arrived.
- `daily-production-report` produces the morning production report.
- `data-consolidate` joins scheduled exports and connector data into one working dataset.

His slide can give each skill one line.